The formative check, as defined in English language arts rule R5 of Anthropic's `k12-lesson-differentiation` skill, is a concrete prompt given in the middle or at the end of a lesson to gauge student readiness. It must appear both in the teacher plan and in the student materials for each level. A tiered exit ticket satisfies the requirement, while a general direction such as "monitor students" does not.